Personal data reaches Anthropic in two kinds of situation: directly from consumers, or in cases where Anthropic serves as a processor, meaning that it handles the data for one of its customers. An individual consumer and a customer for whom Anthropic processes data can both find the company's handling of personal data explained. The explanation for the two cases is spread across three resources taken together, namely Anthropic's Privacy Policy, its Data Processing Addendum, and its Help Center articles.